**Briefing: what the Everlaw listing claims about working in Claude**

A team that keeps its case documents in Everlaw and also uses Claude will find an Everlaw integration in the Claude marketplace on claude.com. The listing presents it as a way to search an Everlaw database, and explore it, inside Claude. Beyond that basic description, the listing makes claims of three kinds, and each is the listing's own statement.

**Capability.** Connecting the two products is said to bring Everlaw's AI and analytics together with workflows built on Claude. The listing names three activities that follow from the connection: searching, analyzing and pulling case insights. It says these draw on the user's own material, in its words "right from your documents."

**Speed.** Pace comes up twice. The searching, analysis and retrieval of insights are described as happening "in seconds," and users are told that they can "move faster on live matters." No measurements accompany either phrase.

**Control and risk.** According to the listing, users of the Everlaw integration remain in control while they work on live matters, and the added speed comes "without risking confidentiality or defensibility." The listing states this as an outcome and does not describe a mechanism behind it.